**Session-level stream: which thread it previews**

The session-level stream in Claude Managed Agents (beta), `GET /v1/sessions/{session_id}/events/stream`, previews the primary thread when opened with `event_deltas[]`. A preview is response text delivered incrementally during generation, and any connection previews only the thread it is reading. Previews from child threads are never cross-posted to the session-level stream. Watching a subagent's text as the model produces it requires opening that subagent's own thread stream.